Effort on Claude Platform on AWS, the control over how many tokens Claude spends when responding, has one model list shared by the Messages API and Managed Agents: Claude Fable 5.2, Claude Fable 5.1, Claude Fable 5, Claude Opus 5.6, Claude Opus 5.5, Claude Opus 5, Claude Opus 4.8, Claude Opus 4.7, Claude Opus 4.6, Claude Opus 4.5, Claude Sonnet 5.6, Claude Sonnet 5.5, Claude Sonnet 5, Claude Sonnet 4.6 and Claude Haiku 5.5. The list contains no Claude Mythos model for either API.